**Some agents in my Terraform results have `multiagent` set to null and others have an object there. What's the difference?**

A null value means the agent is single-threaded. In the `anthropic_beta_agents` data source of the Anthropic Terraform provider (public beta), `items.multiagent` is the multiagent orchestration configuration of a Claude Managed Agents agent. When it is populated, its schema has two read-only nested attributes, `coordinator` and `multiagent_20261001`. A null check separates the agents that have orchestration configured from the single-threaded ones:

```hcl
data "anthropic_beta_agents" "all" {}

output "multiagent_ids" {
  value = [for a in data.anthropic_beta_agents.all.items : a.id if a.multiagent != null]
}
```